# Code review: a planned organization webhook endpoint

A teammate proposed these values for a new endpoint, to be created through the Claude Admin API under `/v1/organizations/webhooks`. An organization webhook endpoint is a URL where Anthropic sends events about your organization. The feature is in beta on the Claude API, under the beta header value `webhooks-2026-10-07`.

```json
{
  "url": "http://203.0.113.10:8443/hooks",
  "name": "Storage alerts",
  "enabled_events": []
}
```

**Comment 1, on `url`.** This value breaks three rules. The scheme has to be HTTPS, the port has to be 443, and the host has to be a public domain name rather than an IP address. Also confirm that no other enabled endpoint in our organization already uses the address, because two enabled ones can't share a URL.

**Comment 2, on `enabled_events`.** A create request needs at least one event type string in this array.

**Comment 3, on optional and generated fields.** `name` and `description` are optional and exist for our own use. Anthropic sets the `id`, which begins with `wep_`, along with `created_at` and `updated_at`.

**Comment 4, on the response.** Save `signing_secret` to secure storage when the create call returns. It begins with `whsec_`, and only the create response and a replace-secret response contain it.

**Comment 5, on capacity.** An organization can hold at most 32 of these endpoints. Count the disabled ones too, since they use up the same allowance.

Revised values:

```json
{
  "url": "https://example.com/anthropic-webhooks",
  "name": "Storage alerts",
  "enabled_events": [
    "external_storage.failed",
    "external_storage.recovered"
  ]
}
```